**I have both Booking.com and TripAdvisor connected to Claude. If I ask for help planning a trip, which one wins? I figured it quietly goes with a default.**

Neither wins automatically. When more than one of your connected apps (services you've linked to Claude) can handle a request, Claude doesn't silently default to one over the other. In your case, asking for help planning a trip leads Claude to show both Booking.com and TripAdvisor and let you pick. After you choose which app to use, Claude proceeds with that one. The order in which the two appear reflects what is likely useful to you, and the decision between them remains yours.